**What actually happens the moment an agent is unpaused on self-hosted Claude Managed Agents? Does everything start running?**

It depends on who owns the session. The agent's own sessions don't start on their own: each waits either for a message or for the answer to an open call. The exception is a session in which a workflow run ends, since that can start a turn with no message.

Coordinators are different. A coordinator is an agent that uses your agent as a subagent, and a coordinator's session can run your agent's work immediately after the unpause. If your agent serves as a subagent anywhere, expect that activity could begin at once.